**`effort` on Claude Sonnet 4.6 and Claude Opus 4.6 for computer use**

Three `effort` values get specific guidance from internal benchmarking of the `computer_20251124` tool (beta header required) on Claude Sonnet 4.6 and Claude Opus 4.6. `medium` gives the best accuracy-to-cost ratio and is the suggested default. `max` is best avoided, since it adds token cost with no accuracy gain on UI tasks. `low` produces fewer output tokens on these two models than disabling thinking entirely, because fewer mistakes lead to fewer retries, which makes it strong for cost-sensitive loops.